`SubscriptionsListenResultResponse` is the successful JSON-RPC response to a `subscriptions/listen` request in Model Context Protocol (MCP) version 2026-07-28. The server sends it when it tears the subscription down gracefully. It contains `jsonrpc` set to `"2.0"`, an `id` of type `RequestId`, and a `result` of type `SubscriptionsListenResult`.

```json
{
  "jsonrpc": "2.0",
  "id": "listen-1",
  "result": {
    "resultType": "complete",
    "_meta": {
      "io.modelcontextprotocol/subscriptionId": "listen-1"
    }
  }
}
```